A bookbinding supplier has only an hour a week to review changes to his shop. He assumes the cleanup should begin with the listings in the worst shape, many of which are obscure items that hardly ever sell.

The catalog refresh in the `seo-ai-visibility` skill of Anthropic's Small Business plugin takes the other approach: it orders products by revenue, not by score. Claude is told to sort by units sold or revenue over the last 90 days, start at the top, and tell the owner that this is what it is doing.

The reasoning concerns the owner's time. Every batch needs his approval, and the guidance calls fixing a product that sells one unit a year "a waste of the owner's approval attention." His limited review hour therefore goes to the products that sell, and the obscure items wait.